An engineering manager received a request in late March 2026 from a developer who wanted a day away from sprint work for Anthropic's conference. Before approving it, he wanted to know who would be speaking and when he could see the program.

Anthropic's March 18, 2026 announcement of Code with Claude, its developer conference, gave a partial answer. Anthropic said the year's agenda included an expanded lineup of technical sessions and talks. The speakers were to come from two groups: Anthropic engineers, and developers at startups and enterprises shipping with Claude. His developer could therefore expect to hear both from the company that makes Claude and from outside teams building on it. For the details, Anthropic told readers to check back in early April for a preview of the full agenda, so the manager could review the program then.